The field `last_used_at` tells when a Claude Tag Bundle credential was last used, as an RFC 3339 timestamp, though it can lag behind the latest use. Until the first use it is `null`. Each SDK language shows that empty state in its own way: `None` in Python and Rust, `nil` in Ruby, `Optional.empty()` in Java and `time.Time{}` in Go. Java and PHP spell the field `lastUsedAt`, while C# and Go spell it `LastUsedAt`. The Claude Tag API is a beta for Claude Enterprise organizations only.